To find out who the current Model Context Protocol (MCP) Maintainers are, meaning the people who steward specific areas of the project, or which Working Groups are developing solutions, a contributor checks the project's maintainer list on GitHub. That list lives on the `main` branch of the `modelcontextprotocol/modelcontextprotocol` repository, in a file named `MAINTAINERS.md`.